# Linux VM or Kubernetes pod: choosing where the self-hosted Agent Proxy runs

Claude Code's self-hosted Agent Proxy is in public beta and can run on a Linux VM or in a Kubernetes pod. Check its limits first. A pod is acceptable only when two conditions hold, and both must be true before any key is put into a Kubernetes Secret.

In both tests below, an outsider is any other workload or account apart from the cluster's own controllers and administrators, plus any identity that such a workload or account can obtain.

**Test 1: does anything else read its secrets?** Every answer must be no, for outsiders in any cluster.

* Can an outsider read the Agent Proxy key or the proxy's Secrets?
* Can one obtain the cloud identity of the proxy or of its node?
* Can one run on the proxy's node or reach its disk?

Include add-ons such as a network plugin in this check, since an add-on can have access to Secrets across all namespaces by default.

**Test 2: does anything else change it?**

* The proxy's images must be pinned by digest.
* No outsider may alter its workload, config, Secrets or service account.
* No outsider may start pods in its namespace or exec into them.

**Decision**

| Result | Choice |
| :- | :- |
| Either test fails or can't be confirmed | Use a VM, and keep the Agent Proxy key out of that cluster |
| Both pass | A pod is allowed |
| Both pass and your self-hosted runners share the cluster | A pod is allowed; also add an admission policy that refuses pods in the runners' namespace that target the proxy's nodes |